Vikram manages bookings at a travel agency and collects deposits by sending clients a Pine Labs link to pay through. One client claims to have paid yesterday, and Vikram's manager separately wants an overview of all links from the past fortnight.

Both requests fit Pine Labs Payments Assistant, the plugin that connects Claude to a Pine Labs merchant account. It monitors payment links by retrieving their details and current status, and it does so in two forms: individually or as a date-range report. For the client, Vikram asks Claude in plain language about that one payment link and reads its current status. For the manager, he asks for a report covering the fortnight's dates. The plugin's tool list includes `get_payment_link`.